**Drugs and Devices Compared in Sections 6.1.1 and 6.1.2**

The FDA Clinical Protocol Template, bundled with the clinical-trial-protocol skill in Anthropic's anthropics/healthcare repository, serves both drug and device trials. Sections 6.1.1 (Study Intervention Description) and 6.1.2 (Dosing and Administration) ask for parallel information about the two kinds of product.

Section 6.1.1 calls for a description of the study intervention or interventions and the control product. The usual place to find product information depends on the product's type and status.

| Product | Usual place to obtain information |
|---|---|
| Investigational drug or biologic | Investigator's Brochure (IB) |
| Licensed or approved drug or biologic | Package insert |
| Licensed device | Device labeling |
| Investigational device | Proposed labeling and/or material safety data sheet (MSDS) |
| Marketed device | Final labeling |

Device studies carry an additional list in Section 6.1.1. The protocol should give sizes, models and a description of each component. Settings and programming, duration of implant or exposure, and frequency of exposure are added if applicable.

Section 6.1.2 asks for the procedures used to select each participant's dose of study intervention and control product. For a drug, four elements are named. Timing covers matters such as time of day and interval. Duration is the length of time participants will be administered the intervention. The planned route might be oral, nasal or intramuscular. The fourth element is the relation of dosing to meals.

Devices have counterparts to these choices. The template acknowledges that much of its dosing text is drug-specific, then observes that certain devices raise similar considerations. Adjustable settings, including those governing energy delivered to participants, are one example, and correct sizing for the individual participant is another. Writers describe these as applicable.